**I assumed the Kajabi connector for Claude stops at courses, emails and pages, with nothing for tags, segments or automations. Correct?**

That assumption is wrong, because the tool list goes further. Alongside its product, email and site tools, the Kajabi connector in the Claude marketplace lists `create_segment`, `create_tag` and `create_automation`, so segments, tags and automations each have a named tool that Claude can call in Kajabi. Two more entries fall outside courses, emails and pages: `create_event` and `add_account_user`. All five appear in the same list as tools such as `create_course`, `create_broadcast` and `create_landing_page`.